**Is going from chart 1.x to 2.0.0 for an MCP tunnel just a matter of changing the `--version` number?**

There are two edits besides the version. They apply to Anthropic's Helm chart for MCP tunnels (research preview on Claude Platform).

First, chart 2.0.0 moves the tunnel ID. Before upgrading, take the `tnl_...` value out of `api.wif.tunnelId`, delete that key from `values.yaml`, and set the value here:

```yaml
tunnel:
  id: tnl_...
```

Leaving `tunnel.id` unset is safe, since the setup component reuses the ID stored in the `mcp-tunnel` Secret, but the explicit move keeps the file accurate.

Second, open the Claude Console and update your Workload Identity Federation rule's scope from `org:manage_tunnels` to `workspace:manage_tunnels`.